**Trying to list or add values on an any-value tag key**

Code that adds a value to a tag key before using it fails when that key takes any value. In the project tags beta of the Claude Admin API, neither listing values nor adding them works for this kind of key. Skip the step and set the value directly on the project. Attempts to list or add get a `400` with `tag_key_not_list` as the error code.